When you already hold a group's ID, such as `rbac_group_abc123`, and want to know that group's name, roles or origin, the Claude API has a lookup for exactly one group at a time. Send an HTTP GET request with the ID as the last path segment under `/v1/compliance/groups/`. This operation is named Get Compliance Group, and its full route is `GET /v1/compliance/groups/{group_id}`.